Entra ID tokens let you manage access to Claude in Microsoft Foundry with Azure role-based access control (RBAC) and integrate with your organization's identity management. They are the alternative to API keys. Setup takes three steps: enable Microsoft Entra ID authentication on the Foundry resource, obtain an access token from Entra ID, and send that token in this header:

```text
Authorization: Bearer {TOKEN}
```